"We'll just have someone click approve on everything," says an operations manager at a retail chain, confident that a person checking each step makes an AI agent safe. Anthropic does not treat that as enough. In describing its webinar "How Anthropic secures its agents," scheduled for January 20, 2027, the company names three risks of giving an agent real access, which are overreach, hijacking and misuse, and says human approval alone won't catch all of them. For that reason Anthropic starts from what it calls a harder assumption: "any single layer can fail." Applied to the manager's plan, the approval click counts as one layer that can fail, so it should not be the only protection. Anthropic itself stacks three layers: the model and its safeguards, the controls the user runs, and monitoring.